**Honest beginner question: I have exactly one agent. Do I need to create workers and threads before a dynamic workflow can do anything?**

One agent is enough. In Claude Managed Agents (beta), a dynamic workflow is written by the session's agent to spread a job over several agents. You may list existing agents for it in `workflows.predefined_agents`, but the list is optional. With no list, the workflow defines every agent that it runs.

Threads need no setup either. A thread is the context-isolated event stream in which one agent works, and the server creates a run's session threads as the workflow needs them. What you should add is a line in the agent's `system` prompt saying when to start a run, because the agent makes that decision and no API call starts one.